Besides comparing a limited partner (LP) statement line by line, the `nav-tieout` skill in the statement-auditor plugin of Anthropic's anthropics/financial-services repository runs three additional checks. Ending capital on this statement should equal beginning capital on next period's draft, if that draft is available. The sum of all LP ending capitals should equal the fund's net asset value (NAV), within rounding. Commitment, unfunded and recallable figures should agree to the commitment register.